Anyone looking under Help > Troubleshooting in Claude Desktop for Delete Cowork VM Sessions and Restart will find it as Delete Cowork Data and Restart from v4.16336.0, released on 2026-11-03. That version also made one reset action remove data beyond the computer. The signed-in account's Cowork tasks are deleted from Anthropic servers ahead of the reset, in cases where the confirmation dialog states this. The action that does so is Reset App Data.